A user who wants to check whether the last round of a Claude eval hill-climb cost more per run may open the HTML report and see nothing but the primary metric. In that setup the `/claude-api hillclimb` loop supplies guardrail, perf, `$/run` and `spend` figures through the markdown status table, pasted beneath the round's headline. The report variant that makes this necessary, as opposed to the full viewer, is the lite report.